Priya maintains an open-source mapping library whose contributor rules live in `AGENTS.md`, a markdown file of project instructions. Claude Code kept ignoring those rules, although the file sat at the repository root. The cause turned out to be an old `CLAUDE.local.md` in the parent folder.

By default, Claude Code reads `AGENTS.md` only when no `CLAUDE.md`, `.claude/CLAUDE.md`, or `CLAUDE.local.md` exists in the working directory or any directory above it. A file like that on the project path is the usual reason `AGENTS.md` goes unread, because Claude reads it instead. Priya's personal `~/.claude/CLAUDE.md` doesn't count against her.

To have Claude read `AGENTS.md` even with such a file present, she types `/config` in a terminal session and sets **Project instructions** to `claude-md-and-agents-md`.